**The `servers/` Directory in anthropics/healthcare**

Anthropic's `anthropics/healthcare` repository on GitHub contains Claude for Healthcare, a single plugin with skills for payer, provider, pharma and general engineering work and with hosted MCP (Model Context Protocol) servers connected. Alongside the plugin, the repository sets aside a top-level directory named `servers/` for a different kind of software.

That directory is meant to hold the source code of customer-hosted MCP servers. Its README describes these as "standalone deployables for data that never leaves the customer's network" and gives two examples of such data: clearinghouse 835s and eligibility.

Packages placed in `servers/` follow an existing pattern, the `modelcontextprotocol/servers` convention. The convention, as the README applies it, has two parts. First, a package can be run with `npx` or `uvx`. Second, a plugin refers to the package by `command` in the plugin's `.mcp.json` file.

The kind of artifact follows the same line. A package in `servers/` is an npm or PyPI artifact, and it is not an installable plugin. A plugin may point to such a package from its `.mcp.json`, but the package and the plugin remain separate things.

All of this describes what the directory is for and how its packages are to be shaped. The README also reports the directory's present state in three words: "Nothing here yet."